A film composer's assistant learns best from tutorials and support articles, and manuals rarely settle her questions. She wants to know whether Claude can look beyond the manuals when she asks about Ableton products.

Ableton Knowledge, Ableton's plugin in the Claude marketplace, lists five tools in addition to its four manual-search tools:

```
search_release_notes
search_knowledge_base
search_videos
search_transcripts
get_ableton_knowledge_info
```

Four of these carry the `search_` prefix, and their names point to release notes, the knowledge base, videos and transcripts. They line up with the material that the listing says Claude searches besides manuals: official release notes, knowledge base articles and video tutorial transcripts. The fifth is `get_ableton_knowledge_info`. The assistant can ask about a technique and have tutorials and articles searched, keeping in mind the listing's warning that the plugin is experimental and its results may be incomplete, outdated or incorrect.